**Q: I added `sshHostProgramsPreinstalled` in the Enterprise Admin Console and nothing changed. Is the console just slow to sync?**

Sync speed isn't the cause. Claude Desktop ignores `sshHostProgramsPreinstalled` in the Enterprise Admin Console, in a bootstrap server's response, and in the device's local configuration. This key, which makes SSH remote sessions use the remote server and Claude Code that an administrator preinstalled on the host instead of copies in home directories, has to be delivered through device management.

Begin with one pilot device before the wider rollout. Turning the key on interrupts running work, so tell users first and deliver the change when nothing runs on the hosts.